**Chapter excerpt: who carries the secret from claim to worker**

Running a self-hosted session in Claude Managed Agents (beta, header `managed-agents-2026-04-01`) takes two acts: something claims a work item from the environment's queue, and a worker runs the session. A claimed work item can carry a secret that Anthropic issues for that session, though it does not always have one. When it does, the worker authenticates with it, so the secret has to travel from the claim to the worker.

If both acts happen in one process, the trip is handled for you. This is true of `ant beta:worker poll` used without `--on-work`, and of `EnvironmentWorker` with `run()` (Go: `Run()`).

Once your code stands in the middle, you become the carrier, and the pickup point depends on the claimer. A script invoked through `ant beta:worker poll --on-work` receives the work item as JSON on standard input and extracts the `secret` field, here with `jq`:

```bash
ANTHROPIC_WORK_SECRET="$(jq -r '.secret // empty')"
export ANTHROPIC_WORK_SECRET
```

Code built on the Python, TypeScript, or Go SDK poller reads `secret` (Go: `Secret`) from each claimed work item. A Python launcher allows for its absence with `work.secret or ""`.

Delivery comes next. Setting `ANTHROPIC_WORK_SECRET` in the sandbox's environment works for both claimers. SDK poller code has a second option, passing the value as an argument to the worker:

| SDK | Method | Argument |
| --- | --- | --- |
| Python | `handle_item()` | `work_secret` |
| TypeScript | `handleItem()` | `workSecret` |
| Go | `HandleItem()` | `WorkSecret` |

One constraint governs the delivery. The agent's commands can read the worker's environment variables, including `ANTHROPIC_WORK_SECRET`. Pass the secret only into the sandbox that serves its session, and never write it to a log.